Operations and the Quality Register are the two live dashboards of the Claude for Manufacturing plugin. They are published to the user's own Claude artifact store and updated in place, following `live-dashboard.md`. That store is not Microsoft 365 (M365), and it is not a system of record. The plugin's artifact style guide, `shared/artifact-style.md`, applies to both dashboards unchanged.